Back from two weeks away, an employment lawyer cannot remember which cases are open or which one she left selected.

One command in the litigation-legal plugin from Anthropic's claude-for-legal repository answers both questions: `/litigation-legal:matter-workspace list`. The `matter-workspace` skill stores each matter in its own folder with a `matter.md` file, and it tells Claude to enumerate `matters/*/matter.md`, read each file's front-matter or first few lines to extract the status, and print a table with these columns:

```
| Slug | Client | Matter type | Status | Opened | Active |
```

The slug is each matter's short name. The matter currently active is marked with `*`. If any closed matters exist under `_archived/*`, they appear under a separate "Archived" heading, apart from her live caseload.